Three machine failures were diagnosed during the night, and a safety coordinator asks where each will land in the morning report. One was marked as a safety matter, one was marked as not, and one has no marking.

The `daily-production-report` skill in Anthropic's Claude for Manufacturing plugin tells Claude to check the `safety_flagged` field on every record whose `source_system` is `breakdown_diagnosis`, before the record goes anywhere. There are three outcomes:

- **True:** the record leads the report, after the lockout lines and above both downtime rankings (by minutes and by frequency).
- **False:** it joins the downtime log as an ordinary row.
- **Absent:** the record is blocked and appears only in a separate "Blocked — safety status unknown" list.

The unmarked failure is never treated like the one marked false. The instruction reads: "Never read a missing flag as false."